Dana is a freelance security consultant with no company behind her. She would like approved access to Claude for both defensive and red-team work, and she hopes to let a friend who helps on weekend jobs borrow her session.

In Anthropic's Cyber Verification Program, individuals are eligible for Defense Access only, so Red Team Access is not open to her as a solo applicant. When an individual holds the grant, that individual is the only person who may use it. Shared sign-ins or sessions are not permitted, nor are browser extensions or proxy tools that expose the session to others, which rules out lending it to her friend. Of the requirements written for all access levels, three apply to an individual: Incident Reporting, Cooperation, and Ongoing Review.